The prefix `/v1/skills/{id}/versions` begins every version operation in the Skills API on Claude Platform. Because `{id}` is the skill ID, each version request passes through the parent skill, the skill that the version belongs to.

```
POST   /v1/skills/{id}/versions              (Create Version)
GET    /v1/skills/{id}/versions              (List Versions)
GET    /v1/skills/{id}/versions/{version}    (Get Version)
DELETE /v1/skills/{id}/versions/{version}    (Delete Version)
```